For an Agent Session to survive a server restart in a chat app modeled on the Simple Chat App demo (`simple-chatapp` in anthropics/claude-agent-sdk-demos), the developer has to save the Claude Agent SDK's conversation transcripts and restore them afterward. The reason is that the SDK holds internal state of its own for multi-turn conversations. Keeping that state in step with the app's storage is the production consideration called transcript syncing.